Scoring "strict per attempt" means that an eval case which passed only on a retry is recorded as a fail. `/claude-api hillclimb`, the flow for improving a Claude-powered app against a fixed eval, applies this rule unless the developer decides otherwise. To apply it, the flow asks whether the eval runner retries failed cases. If the runner does, the follow-up question is which attempt supplies the grade, the transcript and the token usage that end up in the results.